**Create Plugin Version (Claude API)**

Create Plugin Version adds a new version to a Plugin that the organization owns. The caller uploads the new version's files, and that version becomes the one served to members. There is one exception: if the Plugin's served version has been pinned to a particular stored version, the upload does not change what members receive.

```
POST /v1/organizations/plugins/{plugin_id}/versions
```